Finding the lowest fixed or variable mortgage rate in Canada means checking offers from more than one lender, including the Big Banks and other top mortgage lenders. A Claude marketplace plugin claims to do this search and to lay real-time rates out side by side, with the stated goal of saving users time and money. That claim comes from the listing for the Ratehub Mortgage plugin.